**`ant beta:sessions create` as the Daytona demo's test**

`ant beta:sessions create` is the command used to test the claude-quickstarts Daytona demo. It creates a session from the agent ID and environment ID, read from `claude-lock.json` into `$agent` and `$environment`, with an initial `user.message` event:

```sh
ant beta:sessions create --agent "$agent" --environment-id "$environment" \
  --initial-event '{type: user.message, content: [{type: text, text: "Which tools do you have? Try each one."}]}'
```

Uvicorn, the server running the webhook app, then prints a line of the form `[webhook] work=... session=... sandbox=... (created)`.